**MCP Inspector security threat model**

The MCP Inspector's security threat model has five areas: the web backend's token, Docker, secret storage, stdio servers, and the daemon of `mcpdo`, the experimental connection client. On the first, the web client's launch command prints a URL that carries a per-launch API token. On secret storage, the Inspector keeps OAuth tokens, OAuth client secrets, and stdio `env:` values in the OS keychain when one is available. Without a keychain it writes them to `~/.mcp-inspector/secrets.json`, unencrypted unless a key is supplied.